Olu administers IT for a manufacturer on Claude Enterprise, where staff accounts are created automatically from the company's central login system. He removed a former engineer inside Claude and is about to request permanent deletion, but a colleague asks what stops the account from being created again.

The answer is to remove the engineer in the identity provider (IdP), the system the manufacturer provisions users from through SCIM. When a Claude Team or Enterprise organization uses SCIM, a user left in the IdP may be provisioned again. Olu should make the IdP removal before Support is contacted. After that, an Owner or Primary Owner writes to Anthropic Support from their own email address, gives the engineer's email address, and confirms in writing that the account and data should be deleted, which is permanent.